Tiers is the page in the Claude for Government organization admin portal that deals with seat tiers, which decide which models a member can use and how much. On it, an owner can review the seat tiers that Anthropic manages. The owner can also create tiers of their own there, with custom model access and spend limits.